With `text_editor_code_execution`, Claude performs three file operations in the container of the Claude API's code execution tool: creating a file, viewing it and editing it. The container is the sandboxed environment on Anthropic's infrastructure where Claude's code runs. Access is automatic and follows from declaring the parent tool in `tools`:

```json
{
  "type": "code_execution_20260120",
  "name": "code_execution"
}
```

A request needs no separate definition for `text_editor_code_execution`.